Two signs in Claude Desktop's environment selector, found in the **Code** tab, tell an administrator which managed settings applied on a computer where the user signs in with a Claude account. If the saved connections have vanished and there is no **Add SSH connection** option, SSH sessions are off, which is the effect of setting `sshHostAllowlist` to `[]`. If the computer being tested appears grayed out or is missing from the list, local sessions are off, the result of setting `disableDesktopLocalSessions` to `true` on Desktop v1.37937.0 or later. Restart Desktop before looking.